Anthropic's guide "Deploying Claude across your organization" ends its account of Claude Cowork adoption by describing a shared arc. In the chapter "Leveling up with Claude Cowork," Anthropic says the same sequence appeared across very different companies and teams at Anthropic. First, connect Claude to real work. Second, get one deliverable back. Third, encode what worked as a skill, so the successful approach is captured. Fourth, bundle that skill and share it.